Claude has proposed six changes to Mei's stylesheet. She likes four, dislikes one, and wants a different color value in the last. Her instinct is to reject everything and explain again.

The Claude Code VS Code extension lets her adjust the proposal in the diff that opens when Claude asks permission to edit a text file. Under a change, **Accept this change** and **Reject this change** buttons let her keep only some changes; they are available in diffs with up to 100 changes. With the **New Look** setting on, the buttons appear on one change at first and move to the next as she decides. To rewrite the color value, she types in the diff.

She leaves the diff open and unsaved, since saving can accept the edit by accident, and clicks **Yes** in the chat panel to apply it with her adjustments.